**Worked Example: From an Alert to a Detection Rule with the Sumo Logic Plugin for Claude**

This illustrative session shows how three parts of the Sumo Logic plugin in the Claude marketplace can be combined. The requests are examples, and each is paired with the plugin tools that cover it.

**Finding the alert.** An analyst begins by asking for the alerts raised under a particular monitor name. The Alerts capability searches and retrieves alerts by status, severity and monitor name, so any of the three could serve as the starting point. The search tool is `alerts___alertsSearch`. To open one result, the analyst asks for it by ID, which corresponds to `alerts___alertsReadById`.

**Examining the logs.** Next the analyst asks for logs from the hour around the alert, with the results aggregated. This falls to Log Search, which runs Sumo Logic queries through `log-search___runLogSearch` and provides time-range filtering, aggregation and auto-parsing.

**Checking existing rules.** Before adding anything, the analyst asks which detection rules already exist. Detection rules are part of the plugin's Cloud SIEM (security information and event management) capability, and they are queried with `rules___getRules` and `rules___getRule`.

**Creating a rule.** The plugin can create two kinds of detection rule. If the analyst wants a threshold rule, the tool is `rules___createThresholdRule`. If a match rule is wanted, the tool is `rules___createTemplatedMatchRule`.